**How far to trust `file_name`, `media_type`, and `size_bytes` (Inference hooks)**

`file_name`, `media_type`, and `size_bytes` describe an upload in an Inference hooks file frame, which file checks (beta) send to a Claude Enterprise organization's AI security server. None of the three is guaranteed to match the actual file. The caller picks the name, and Anthropic may clean or shorten it. The caller can also influence the reported type and size. Separately, `file_name` can contain personal data, as can `actor` and `content`, so those three fields belong outside general-purpose logs.